**Q: The macro side of the catalyst-calendar skill only follows the Fed, doesn't it?**

No, the Fed is one item among several. The catalyst-calendar skill in the anthropics/financial-services repository does track Fed meetings by their FOMC dates, but its macro events list goes further. It includes the jobs report, CPI and GDP releases. Decisions by other central banks are covered too, with the ECB and BOJ given as examples. Geopolitical events with market impact complete the category. Whether macro events are included at all is a choice made in the skill's first step, when the coverage universe of tracked companies and the time horizon are defined.